**Which directory and service to use when replacing the worker signing key**

To make self-hosted Claude Managed Agents create a new key for signing workers' tokens on Docker Compose, you stop the server and delete the stored key. Mid-upgrade, remain in the old Compose directory; after an upgrade, stop running work and use the running stack's directory throughout. Halt the server with `docker compose stop cma-server`, substituting `cma-onprem` for releases up to 0.15.0. Then pipe the deletion of `worker_token_key` into `psql`:

```bash
echo "DELETE FROM store_config WHERE key = 'worker_token_key';" \
  | docker compose exec -T postgres sh -c 'psql -U "$POSTGRES_USER" -d "$POSTGRES_DB"'
```